The API versions page for the Claude API, at `https://platform.claude.com/docs/en/api/versioning.md`, serves as the starting point for version migrations. Each Claude API version has a migration guide, and this page links to every one of them. A developer opens it, finds the version of interest and follows the URL to that version's guide.